**Before I run the certificate renewal on our Claude Enterprise MCP tunnel, is there anything I need to check? Docker is complaining `bind source path does not exist`.**

Yes, two things. That Docker message can mean the whole `data/` directory of your Docker Compose install is gone. If it was lost entirely, create the data directory again before you do anything else.

Second, if the tunnel's setup component is what issues your server certificate, look at how its last run ended. When that setup run failed, run setup again first, and only then start the renewal. If you issue the certificate yourself, you skip those setup-component steps and renew your own certificate.